How should a per-job credential get into a container? A developer of a real-estate listing writer had been setting it as a plain environment variable when launching each one.

For production workers on a self-hosted Claude Managed Agents server, that credential is the work item's secret, which the server accepts for one session only. Don't set `ANTHROPIC_WORK_SECRET`. Put the secret in a file that only the container's user can read, and set `ANTHROPIC_WORK_SECRET_FILE` to the file's path.

One way is to pipe the secret to the container's standard input. The container writes the file first and then starts the worker, which is the process that runs the agent's tools. In this sketch, the path is an example and `...` stands for the worker's arguments:

```bash
(umask 077; cat > "$HOME/work-secret")
export ANTHROPIC_WORK_SECRET_FILE="$HOME/work-secret"
cma-with-egress cma-with-repositories ant beta:worker run ...
```